**Briefing: New Look in Claude Code for VS Code**

*What was announced.* On December 7, 2026, Anthropic's changelog reported that New Look had become available in the Claude Code extension for VS Code. New Look is the name of a redesign that covers two parts of the extension: the chat panel and the sessions list. The entry, titled "New Look is now available in Claude Code for VS Code," was filed under the IDE surface and the Engineering department.

*Who gets it automatically.* The changelog summarized the redesign as "on by default for new installs." The precise condition has two parts. The version of the extension that the user first installed must be 2.1.339 or later, and that install must have been in desktop VS Code. A user who meets both parts has New Look switched on without changing anything. The condition refers to the version first installed, which can differ from the version currently running.

*What version 2.1.339 added.* The release that marks the threshold for the default also extended the redesign. According to the changelog, version 2.1.339 brought further New Look features, and it gave navigation commands as examples. These commands let a user jump between sessions and jump between prompts written earlier. The changelog introduced them with "such as," so they are examples of the additions and are not presented as a full list.